**Only 20 shares came back for a plugin that's shared with far more people. How do I get the rest?**

List Plugin Shares in the Claude Plugins API (Claude Enterprise only) is paginated, and 20 items is the default page size. The `limit` query parameter changes it to any value from 1 to 100.

Each response holds a `data` array of shares and a `next_page` field, which is either a string token or null. To continue, send that token as the `page` query parameter, whose maximum length is 2048, on the following request:

```bash
curl "https://api.anthropic.com/v1/organizations/plugins/$PLUGIN_ID/shares?limit=100&page=page_MjAyNi0wOS0xNlQxNDowNTowOVo" \
    -H 'anthropic-version: 2026-10-21' \
    -H "Authorization: Bearer $ANTHROPIC_API_KEY"
```

Replace the token shown with the `next_page` value from your own previous response.